# How to write the opening prompt for a literature review with Claude

Claude can search PubMed for papers on your research question, help you choose what to read first, and organize findings as you upload and read each paper. These steps follow Claude Academy's example prompt, which concerns the gut-brain axis and mood disorders.

**Step 1: Connect PubMed.** This connection is required for the workflow. It opens the whole PubMed database to Claude, so the search goes beyond papers you have already collected.

**Step 2: State the topic.** The example opens with: "I'm beginning a literature review on the gut-brain axis and its role in mood disorders, specifically depression and anxiety."

**Step 3: List your sub-questions.** The example names three things to understand:

- Mechanisms linking gut microbiome changes to mood regulation
- Evidence for probiotic interventions in clinical trials
- The role of inflammation and neurotransmitter production

**Step 4: Define the search.** The example says: "Search PubMed for the most relevant papers from the last 5 years and create a structured reading guide that helps me prioritize what to read first."

**Step 5: Specify the deliverable.** Ask for a Word document that serves as a research roadmap, with visual hierarchy, color-coding by study type, and space for your notes.

**Step 6: Describe the look you want.** Claude falls back on default styling when a prompt contains no design cues. The example uses phrases such as "beautifully designed", "premium research tool" and "clear visual hierarchy". Specific wording of this kind lets Claude make unique choices of typography, color and formatting.